Whether Claude makes a tool call in the Claude Messages API depends on two pieces of reading: the request from the user and the plain text that the developer wrote about each tool. That text lives in the `description` field of the tool definition, the JSON block sent in the request's `tools` list. When Claude does call a tool, it refers to the tool by an identifier such as `lookup_project_status` or `get_permit_status`, and the identifier is set in the definition's `name` field.